**Letting the host provision its own tunnel credentials**

Fetching a tunnel token, creating a CA and server certificate, and registering that CA with Anthropic can all be automated when deploying MCP tunnels for Claude Platform, a research preview feature. The deciding question is whether the host has an OIDC identity provider, such as SPIFFE or the metadata server of a cloud VM. If it does, the setup component performs those steps through Workload Identity Federation; this recommended route to the Tunnels API is called programmatic access. If it does not, the operator falls back to the manual flow.